**`file_unchanged` removed, `lossy` added**

`file_unchanged` was a variant of `FileReadOutput` in `sdk-tools.d.ts` until version 0.3.317 of the Claude Agent SDK for TypeScript removed it. After that change, a repeated Read returns the file content. `lossy`, added in the same version, is a field on utf-8 answers from `readFile()`. It is `true` when decoding replaced bytes that are not valid UTF-8.